`efs` is the program key under which a retrieved Claude API user profile reports the data retention exemption. Inside `programs`, the `efs` object has `features`, and `data_retention_exemption` is a feature there with its own `status`. When Anthropic has approved an end customer (a platform's customer) for zero data retention (ZDR), the profile contains:

```json
{
  "programs": {
    "efs": {
      "features": {
        "data_retention_exemption": {
          "status": "active"
        }
      }
    }
  }
}
```

This status appears when the profile is retrieved by ID; the list call doesn't return it.